Slides in a competitive landscape deck can go wrong physically: a title spills past its space, two elements sit on top of each other, or text is cut off at the edge of its container. Three checks guard against these faults, requiring titles that fit, no overlapping elements and unclipped text kept inside containers. They form the layout group of the quality checklist that the competitive-analysis skill gives Claude, in the Market Researcher agent plugin of anthropics/financial-services.